**Q: Before writing any code, I'd love to just see my user profiles from a terminal. What's a curl command for the Claude API that does it?**

Put your API key in the `ANTHROPIC_API_KEY` environment variable and call the beta List User Profiles endpoint, `GET /v1/user_profiles`:

```bash
curl https://api.anthropic.com/v1/user_profiles \
    -H 'anthropic-version: 2026-10-21' \
    -H "Authorization: Bearer $ANTHROPIC_API_KEY"
```

The key travels as a bearer token in the `Authorization` header, and the version header is `2026-10-21`. With no query parameters you get the first page: up to 20 of your organization's profiles, newest first, in `data`. This command targets `api.anthropic.com`. Claude Platform on AWS and Google Cloud (Anthropic managed) use different URLs and credentials.